### My tool returns a plain string. How is it packaged?

*Beginner here. My test-runner function gives back `"All 42 tests passed."` and I was about to put that string straight into `content` for Claude Managed Agents. Is that right in the Python SDK?*

Wrap it first. On a `user.custom_tool_result` event, `content` is a list of content blocks, and text output becomes a block with `"type": "text"`. There is a second list one level up: the whole event goes inside `events` when you call `send`.

```python
client.beta.sessions.events.send(
    session_id=session.id,
    events=[
        {
            "type": "user.custom_tool_result",
            "custom_tool_use_id": "sevt_abc123",
            "content": [{"type": "text", "text": "All 42 tests passed."}],
        }
    ],
)
```

Replace `sevt_abc123` with the `id` of the `agent.custom_tool_use` event that asked for the tool.